**Claude searches, but my deferred `SendSlackMessage` tool never shows up. I'm on the regex variant of the Claude API's tool search tool. How do I debug this?**

The cause is that Claude's regex pattern matches none of the four fields that get searched: the tool's name, its description, its argument names, and its argument descriptions. Review all four, not only the name.

Next, take the `pattern` from the `input` of the `server_tool_use` block and try it in Python, since `tool_search_tool_regex_20251119` uses `re.search()` patterns:

```python
import re; re.search(r"your_pattern", "SendSlackMessage", re.IGNORECASE)
```

Repeat the test with the description and argument text as the second argument. You can rule out the mixed-case name, because matching is case-insensitive. Adding common keywords to the description improves the tool's discoverability.